Someone investigating a PagerDuty incident can ask the API for two kinds of neighbouring incidents, according to the pagerduty-api skill in Anthropic's claude-tag-plugins repository. Earlier incidents that resemble the current one come from `GET /incidents/{id}/past_incidents`. Incidents grouped as related by ML (machine learning) come from a separate call, `GET /incidents/{id}/related_incidents`.